**If our Enterprise Frontier Safeguards application is approved, does the data retention exemption switch us to zero data retention? We don't have it today.**

No. The data retention exemption doesn't turn on Legacy zero data retention (Legacy ZDR). It helps only an organization that already has Legacy ZDR, by letting it use supported Covered Models, the models that require data retention, under Legacy ZDR.

Two more limits apply. The organization has to be for internal use and can't have HIPAA readiness turned on. And an exemption that comes from the Enterprise Frontier Safeguards (EFS) application in Anthropic's Verification Portal doesn't cover Cyber Verification Program requests. EFS itself is in beta.